Not every standalone Claude Console organization can enable the Compliance API on its own, because self-service access goes to Claude Enterprise organizations and only the eligible standalone ones. For a Console organization on the Claude API, the account team or Anthropic support is the next stop once two things are confirmed: the user is an admin, and no parent organization sits above the organization. Run those checks whenever the **Compliance** page shows a page-not-found error or is missing its **Compliance API** section.